A postdoc joins a materials lab with months of Claude Science work saved on her laptop under a different login. She asks the lab's administrator, Farid, whether the option for bringing that work into her new organization account has been changed.

Farid can check through the Claude API. `GET /v1/compliance/activities` returns `ClaudeOrganizationSettingsUpdated` activities, and in their `updates` arrays he looks for the `type` `claude_science_local_work_import_enabled`. It records a change to the Claude Science setting that lets members access projects, sessions, and artifacts previously saved on their computer under other sign-ins, and add them to their account in the organization.

```json
{
  "type": "claude_science_local_work_import_enabled",
  "current_value": true,
  "previous_value": false
}
```

The values after the change (`current_value`) and before it (`previous_value`) are optional booleans or null.